**Which missing Claude Managed Agents features on Amazon Bedrock have a recommended stand-in? I'm filling in a migration checklist.**

Three features that are unavailable in this beta have substitutes:

| Not available | Do this instead |
| --- | --- |
| Inference geo setting | Choose the location with the model ID's prefix |
| Scheduled deployments | Start sessions with Amazon EventBridge Scheduler |
| Session budgets | Track each session's `usage` field in your application |

The model ID is an inference profile ID such as `us.anthropic.claude-sonnet-5-5`, and its prefix (`us.`, `eu.`, or `global.`, for example) determines where the model runs. The usage field is spelled `Usage` in C# and Go. With no session budget on Amazon Bedrock, your own code does the tracking.